`last_error` describes the most recent failed delivery to an Anthropic telemetry destination, as returned by the `anthropic_telemetry_destinations` data source in the Anthropic Terraform provider. Example messages are `temporary DNS failure`, `TLS failure`, `timeout`, `connection failure`, `invalid address`, `HTTP error (status 503)` and `redirect (status 301)`. One message covers two situations: `invalid address` appears both for a hostname that doesn't exist and for an address that isn't publicly routable.